**`/ultrareview` uploads and renamed key files**

`/ultrareview` is a Claude Code command that uploads files, and it keeps key files on your machine. Version 2.1.280, dated September 22, 2026, improved these uploads to cover renamed copies of key files as well. Two examples of names that began staying local with this release are `id_rsa copy` and `kubeconfig (1).yaml`.